**Mock interview: raising effort in the middle of a cached Claude conversation**

**Interviewer:** Your contract-drafting assistant runs on the Claude Messages API and relies on prompt caching, where prefixes from earlier turns are reused. Forty turns in, the user asks for something much harder. How do you get more effort from the model?

**Candidate:** Effort controls how many tokens Claude spends on a response. It normally goes in `output_config.effort` at the top level of the request and applies to that whole request. The feature is always on, so a request without the field runs at the model's default level. The obvious move is to send a higher value on the next call.

**Interviewer:** Is there a drawback?

**Candidate:** Yes. The rendered prompt is shaped by the top-level value, so switching it between requests can invalidate cached prefixes from earlier turns, either all of the cache or part of it.

**Interviewer:** What would you do instead?

**Candidate:** I would use per-message effort, which sets the new level for later turns through a `system` message placed in `messages`. That route preserves the cache, and the cache is what decides between the two methods.

**Interviewer:** Does it work everywhere?

**Candidate:** No, the model has to support it. Claude Sonnet 5.5 does on supported platforms, with one exception: under `thinking: {"type": "between_tools"}`, a per-message `output_config.effort` at a different level returns a 400 error, so I would use adaptive thinking there.

**Interviewer:** And on a model with no per-message effort?

**Candidate:** If the session is long and I depend on the cache, I settle on one level before the first request and leave it alone until the session ends.